**Q: Can I reuse my hosted scheduled deployment setup as is on our own Claude Managed Agents server? It attaches a repository.**

The creation process carries over, but the repository doesn't. Once your client points at your self-hosted Claude Managed Agents server, you create a scheduled deployment (an agent that runs at set times) just as you would on the hosted service. The self-hosted server is stricter in two places:

- **Initial events:** it accepts only user messages.
- **Resources:** it accepts only memory stores.

A repository isn't a memory store, so a self-hosted scheduled deployment can't use one, and the same goes for an uploaded file. Remove those resources, along with any initial event that isn't a user message, before you create the deployment.